The Claude Cookbook's "Session memory compaction" recipe (January 2026) takes a proactive approach to long Claude conversations. Compaction means compressing the conversation into a structured summary, called session memory, so that work can continue within context limits. The recipe builds this memory in the background ahead of time, which makes compaction instant at the moment it is needed. It contrasts this with reactive approaches, which do nothing until the context is full and so expose users to jarring context-limit interruptions.